**What Claude Opus 4.8 reads, how it reasons and what it knows**

Three properties shape an answer from Claude Opus 4.8: the material in the request, the thinking that the model does, and the knowledge that it was trained with.

The material can be text, images or both, and the reply is text. It has to fit a context window of 1M tokens. How much prose that represents depends on the tokenizer, which divides text into tokens. Claude Opus 4.7 introduced the current one, and on it 1M tokens hold roughly 555k words, or 2.5M Unicode characters. Models before Claude Opus 4.7 fit about 750k words into the same count, so an older estimate overstates the room by nearly 200k words.

Thinking on Claude Opus 4.8 is adaptive. The amount is the model's own decision, and the developer steers it with the effort parameter, which is `high` on the Claude API unless a request sets it. Earlier Claude models had a manual mode, extended thinking, controlled by `budget_tokens`. Claude Opus 5.6, the current Opus model, keeps the 1M-token window and the 128K max output, yet differs on two points: its adaptive thinking is listed as always on, and its effort default is `medium`.

Trained knowledge has an end date. The reliable knowledge cutoff names the point through which a model's knowledge is most extensive and reliable. Claude Opus 4.8 reaches January 2026, and its training data ends in that month as well. Each model in the current lineup goes further: June 2026 for Claude Haiku 5.5 and Claude Fable 5.2, and October 2026 for Claude Sonnet 5.6 and Claude Opus 5.6.